A maintenance planner reads that a bearing probably caused yesterday's stoppage. She wants to see what backs that guess, how sure it is, and whether anyone drafted a change to the PM plan.

Optional diagnosis fields in the downtime record of the claude-for-manufacturing plugin (anthropics/claude-plugins-official) carry those answers from the `breakdown-diagnosis` skill to `daily-production-report`. `diagnosis_ref` points to the ranked diagnosis the record came from. `leading_cause` is the top-ranked candidate, as text. `cited_work_orders` lists maintenance work orders supporting that cause. `pm_adjustment_proposed` is a boolean saying whether a PM plan change was drafted. `leading_cause_confidence` is an enum of `high`, `medium` or `low`, and never a bare percentage. The worked example in the contract `downtime-record.md` shows:

```yaml
diagnosis_ref: "diagnosis/2026-09-08/HAAS-VF4-02"
leading_cause: "Spindle bearing failure, accelerated by coupling misalignment"
leading_cause_confidence: medium
cited_work_orders: ["LMB-14022", "LMB-13781"]
pm_adjustment_proposed: true
```